**Design note: known gaps in an internal Claude reporting pipeline**

Our pipeline reads the Claude Enterprise Analytics API for usage and the Compliance API Activity Feed for member activity. Changes from November 2026 mean that a lower number in either one may not reflect lower usage. The pipeline handles three cases.

**Skills and plugins that we built.** A new rule for counting chats in Chat and Cowork unified as sessions was announced on November 20, 2026. For chats under that rule, the Analytics API lacks the names of some skills and plugins not made by Anthropic. We accept `null` for `attributed_list_price` in Get Skill Usage and label `estimated_overage_spend` as possibly low. We show the `plugin_name` value `third-party` from Get Plugin Usage as its own row, since our plugins can appear there. `distinct_skills_used_count` in List User Activity carries a note that it can omit these skills.

**Connector users.** The same change could lower `individual_auth_distinct_user_count` and `managed_auth_distinct_user_count` in Get Connector Usage. The fix announced on November 23, 2026 covers data from November 19, 2026 (UTC) onward and, for most organizations, brings back most of the missing users. We reload those days and leave earlier ones marked, because they are not recounted. Alerts on other connector, skill, and plugin counts allow movement in both directions.

**Account activities.** Since the change of November 13, 2026, the Activity Feed records activities that belong to a member's account only if the member's email domain is one that our parent organization has verified. Sign-outs, account deletions, and sign-ins by email link or social login are in this group. SSO sign-ins are unaffected, and entries recorded before the change remain. Closing this gap for members on other domains requires verifying those domains. Verification can affect SSO, so the identity team reviews each domain first.